Better outreach, and not just faster outreach, was an aim behind a Claude drafting skill that Cyera built from its top-performing BDRs (business development representatives). In the view of Cyera VP of AI Steve Klementowski, saved time was only part of the point, since the skill was "also trying to drive quality improvements." His remark appears in Anthropic's case study of Cyera, a cybersecurity company.